`user-profiles-billing-2026-10-01` is the beta header for Linked billing, a beta feature of the Claude API in which a customer approves a developer's app and the customer's Claude organization pays for the usage. The header is not needed on every call. It is required only on requests that send `billing_policy`; a request without `billing_policy` can leave it out.